Serving Claude models to free users and paying users alike, next to large language models the company had built in-house, was how Perplexity's search engine was set up in Anthropic's customer story. Perplexity's infrastructure is built on AWS, and the route it used to deliver Claude on both versions of its search engine was Amazon Bedrock.